`ANTHROPIC_API_KEY` is an environment variable that changes how Claude Code, Anthropic's coding tool for the terminal and IDEs, authenticates. When the variable is set on the system, Claude Code uses that API key rather than the user's Claude subscription. This holds for Pro, Max, Ultra, Team, and Enterprise plans alike. The consequence is financial: the work produces API usage charges instead of drawing on the usage included with the subscription.